Picture a Claude Managed Agents session running overnight with no person at the keyboard. One of its tool calls pauses for approval, and the Ruby loop reading the event stream must reply. The right reply for this unattended run is `deny`. A loop hard-coded to send `allow` for each paused call is what must be avoided. Pauses of this kind can occur under the permission policy named `auto`, set as `permission_policy: {type: "auto"}`.

```ruby
# Unattended run, handling a tool use event from the stream
if event.evaluated_permission == :ask
  client.beta.sessions.events.send_(
    session.id,
    events: [{
      type: "user.tool_confirmation",
      tool_use_id: event.id,
      result: "deny"
    }]
  )
end
```